**My check comparing `aud` to a string keeps failing on Claude Tag tokens, even though the debug output looks like a plain string. Why?**

The `aud` (audience) claim in a Claude Tag identity token is a JSON array with one element, and some libraries print a one-element array as a bare string. In a token sent to a gateway registered as `https://gateway.example.com`, the claim looks like this:

```json
"aud": ["https://gateway.example.com"]
```

Set your JWT library's audience option and let it do the comparison rather than matching the raw claim text. A passing audience check isn't sufficient by itself, since `aud` identifies the destination and not your organization. Always check the subject in `sub` too, because it names your organization and the agent.